An online coding school launches a fresh container for every student exercise that an agent reviews. Each container should do one job and then stop, but the developer's first version keeps looking for more jobs, so a cleanup script has to kill it.

Claude Managed Agents (beta) has a command made for this shape. In a `self_hosted` environment, where workers on your own hosts run the sessions, the `ant` CLI provides:

```bash
ant beta:worker run
```

It handles one claimed session and exits. That makes it the right entrypoint for a per-session sandbox such as the school's container. The related command `ant beta:worker poll` has the other role, which is claiming work items from the environment's queue. The developer should put `run` in the container's entrypoint, so the process ends after its single session.